While streaming a Claude Agent SDK query that delegates work, an application may want to label the messages produced inside a subagent, the separate agent instance handling a subtask. Those messages carry a marker that code in either Python or TypeScript can test. A TypeScript loop body does it this way:

```typescript
const msg = message as any;
if (msg.parent_tool_use_id) {
  console.log("  (running inside subagent)");
}
```

The marker is the `parent_tool_use_id` field.